# Questions from Cowork users about Claude Desktop v6.6395.0

These answers cover changes released on 2026-11-17 in Claude Desktop v6.6395.0.

**Can Claude in Cowork turn my `.eps` logo into another format?**
No. The release removed Ghostscript from Cowork, so Claude can't convert or render `.eps` and `.ps` files there anymore.

**Claude used to shrink my PDFs with `gs`. What happened?**
The commands `gs`, `ps2pdf` and `pdf2ps` went away with Ghostscript, so Claude can no longer run them, including to make a PDF smaller.

**I renamed a folder on my Mac that a cloud session was using. Must I connect it again?**
Not if you accept the new prompt. On macOS, Cowork offers to keep a folder connected to a cloud session when the folder is renamed or moved.

**Claude asked to delete a scheduled task, and Enter didn't delete it. Why?**
Delete on that card requires a click as of this release. Read the card before clicking, because it warns that sessions the task started may be removed along with it.

**Why does Tab land on Deny when Claude asks about a website?**
Website permission cards in Cowork were reordered. Deny is first and the main Allow button is last.

**My approval shortcut only highlighted the button. Is it broken?**
It is working as changed. If keyboard focus is outside the approval card, the first press of the shortcut moves focus to the button. Wait a moment and press the same key again to confirm.